A small team making a recipe-planning app has a working MCP server, and so far they email the server address to each customer, who pastes it into Claude by hand. They want people to find it on their own while using Claude.

The route is Anthropic's directory submission form. Submitting the server through that form is how an MCP server comes to appear in Claude products; listing it on the open MCP Registry or in the `modelcontextprotocol/servers` GitHub repository doesn't do this. Anthropic reviews the submission. Once approved, the server becomes a directory connector: users can browse and search for it, and it is automatically eligible for Suggested Connectors, where Claude recommends it in a chat when it's relevant to the task. The team also receives a slug, which can't change afterward, for a permanent listing URL:

```text
https://claude.ai/directory/connectors/SLUG
```